**Test connection sends nothing for Vertex AI in earlier Claude Desktop on 3P releases**

On earlier releases of Claude Desktop on 3P, clicking **Test connection** for Google Cloud's Agent Platform (the **Vertex AI** provider) makes no test request at all. That holds for every credential kind, including **Cloud vendor profile**, which newer releases do test. An administrator can recognize this older behavior by the text of the result, which reads `Vertex auth cannot be probed from the main process.`